Malik runs a small catering business and learns best from his own work. Generic examples rarely stick with him, and he has barely used AI so far, so he doubts he has anything to practice on.

The first exercise of Claude Academy's AI Capabilities and Limitations course, "Mapping Your Current AI Use", is built around the learner's own tasks. It asks for a list of 4–6 tasks the learner actually used AI for in the last two weeks. Someone in Malik's position, who hasn't used AI much yet, lists tasks they would like to use it for instead. He should keep the list after finishing, because it is the foundation for every exercise that follows, and the course returns to it in every lesson.